**Pre-launch checklist for an application that consumes Claude Managed Agents events**

Go through these items before real users reach a client that reads permission results.

- [ ] **All three event types are covered.** The outcome of a permission check, `evaluated_permission`, arrives on `agent.tool_use`, `agent.mcp_tool_use` and `agent.custom_tool_use`, whichever permission policy is in force. A handler that watches only `agent.tool_use` misses MCP and custom tools.
- [ ] **A missing outcome is survivable.** Some `agent.custom_tool_use` events come without `evaluated_permission`, so the field cannot be treated as required.
- [ ] **Unfamiliar values fall through to a default.** The `evaluation` object names a policy in `type` and, under the `auto` policy, can hold a `reason_code`. An unrecognized value in either place must not raise an exception or halt processing.
- [ ] **Old events display correctly.** Events recorded before `evaluation` existed lack the object. Map `"allow"` on them to the `always_allow` policy and `"ask"` to `always_ask`.
- [ ] **Reason codes stay out of the user interface.** `high_risk` and `indeterminate` exist for your branching logic and your audit records. Search the templates to confirm that no screen prints them, and write your own message for end users.
- [ ] **Review requirements match the policies.** List the tools whose calls a person has to approve in advance and confirm that each has `{"type": "always_ask"}`. `auto` does not meet that requirement: whatever the server deems safe runs unseen, and the effects may be permanent.

A passing run of this list includes at least one event of each type, one archived event without `evaluation`, and one with a made-up `reason_code` to exercise the default branch.